The kind of result a person needs from Claude points to the tool to choose. A complex problem that calls for step-by-step reasoning fits extended thinking. A question that depends on current information fits web search, which adds real-time results to what Claude knows. A comprehensive report synthesized from web findings is the job of Research, Claude's deep research mode.